**How do I get a chronological series out of the Claude usage analytics API for a chart? The rows look shuffled and some hours are missing.**

They are ranked, not shuffled. The Usage and Cost Analytics API (beta) sorts rows by `order_by`, largest first. For a time series, set a `time_bucket_width` and add `order_by=time`. That puts the newest bucket first, and `order=asc` flips it so the oldest comes first, which suits a left-to-right chart. These parameters go alongside `starting_at` and `ending_at`:

```
time_bucket_width=1h&order_by=time&order=asc
```

As for the gaps, an empty bucket produces no row at all. Your charting code should build the full time axis itself and not count on receiving one row for every hour in the range.